Reading request logs for a birdwatching companion app, a developer notices that a few calls compel the model to use a particular tool. She didn't write that behavior, and she plans to move the agent to an added model that doesn't accept such requests.

Those calls come from the self-hosted Claude Managed Agents server, and they have a single purpose. The server sends a request that forces the model to call one tool only to run a `web_search` or `web_fetch` call. No other tool leads to one.

Whether a model accepts that kind of request is declared by `forced_tool_choice_supported` in its entry under the file-only `models.settings` map:

```yaml
models:
  settings:
    birding-model:
      fast_supported: false
      forced_tool_choice_supported: false
```

With `false`, the server never forces a tool on `birding-model`.